**Q: Our team uses Claude Code on Bedrock from a network with restricted outbound traffic, and startup used to hang for minutes. Was that ever fixed, and what else came with it?**

Claude Code 2.1.206 fixed a multi-minute Bedrock startup hang that occurred when an `awsCredentialExport` helper was used on networks with restricted egress. If your setup used that helper, this is the matching fix.

Other changes in 2.1.206 included:

- `/cd` gained directory path suggestions, matching how `/add-dir` behaves.
- `/login` began supporting Anthropic-operated public gateway endpoints.
- `/code-review` findings improved in quality on claude-opus-4-8 across all effort levels.